**Allowing automatic checks for an organization**

Several scientists at a diagnostics startup ask their operations lead why they can't have Claude recheck analyses automatically. She is an Owner of the company's Team plan and wants to know what to switch on.

On Team and Enterprise plans, Claude Science auto-review is off by default for the organization. Auto-review has Claude check its work after an analysis in which it ran code. As an Owner, she goes to **Organization settings > Claude Science** (claude.ai/admin-settings/claude-science) and turns on **Auto-review for Claude Science sessions**. Each member can then turn on auto-review for themselves.

Auto-review draws down usage faster for members who turn it on and can increase the organization's spend. Members without access can still run the Reviewer on demand. Enterprise organizations with custom roles also enable it per role, and it isn't available to every Enterprise organization yet.